**Worked example: re-estimating `max_tokens` for a report writer on Claude Sonnet 5**

Suppose a job writes reports of about 3,000 tokens on Claude Sonnet 4.6. Its Claude API requests set `max_tokens` to 3,500 and include no `thinking` field. What happens to that limit on Claude Sonnet 5?

**Step 1: recount the text.** The new tokenizer in Claude Sonnet 5 produces approximately 30 percent more tokens for the same text. The report becomes roughly 3,000 × 1.3 = 3,900 tokens, which already exceeds 3,500. Treat 3,900 as an estimate, since the real increase varies with content and workload shape.

**Step 2: add thinking.** With the `thinking` field absent, Claude Sonnet 4.6 did not think, but Claude Sonnet 5 runs adaptive thinking. `max_tokens` is a hard cap on all output, meaning thinking and response text together, so the report now shares its budget. Every workload that ran without thinking on Claude Sonnet 4.6 needs this limit revisited.

**Step 3: consider effort.** Effort is the parameter that tunes intelligence against token spend. At `high`, `xhigh` or `max`, Claude Sonnet 5 needs headroom for thinking and tool calls. On a long task with too little room, the response might be almost all thinking, then a cut-off report ending with:

```text
stop_reason: "max_tokens"
```

**Step 4: choose the settings.** Raising `max_tokens` resolves that truncation, and so does dropping to `medium` effort. In this example the limit must rise regardless, because the report alone is likely to overflow 3,500. Because the job previously ran with thinking off, it is also worth trying thinking on at a lower effort level.